Priya leads engineering at a logistics startup where most developers code with Claude Code every day. At a team retro, someone asks whether the company could let Anthropic learn from their real coding sessions so that Claude gets better at this kind of work.

Anthropic's Development Partner Program exists for that purpose. It is an optional program in which eligible organizations voluntarily share their Claude Code sessions with Anthropic, which uses them to improve its services, including model training.

Priya's first check is the company's contract. Accounts on Anthropic's zero data retention agreement are not eligible for the program. How the account is billed matters next. Organizations on invoice billing ask their Anthropic account executive about eligibility, while the Claude Console doesn't currently offer prepaid-billing accounts an option to join.